# Server-side and client-side refusal fallback

A Claude model that declines a request for safety reasons ends its response with `stop_reason: "refusal"`. Without further setup the request simply stops there. A refusal fallback gives the request to another model, and Claude Platform offers two places for that handoff to happen.

## On the server

In the first arrangement the Claude API performs the retry. The caller adds the `fallbacks` parameter to a beta Messages request, and a declined request is re-run on the fallback model inside the same call. Code for Claude Fable 5.2 (`claude-fable-5-2`) should include the parameter by default. Its value is either an array that names models, as in `fallbacks=[{"model": "claude-opus-4-8"}]` in the Python SDK, or the scalar `fallbacks: "default"`. The beta value `server-side-fallback-2026-07-01` enables either shape.

A rescue is never certain. The fallback model may refuse too, so an application still inspects the last response: if its `stop_reason` is `"refusal"`, the whole chain of models declined.

## In the client

The server-side parameter does not reach every way of calling Claude. Amazon Bedrock, Vertex AI and Microsoft Foundry do not offer it. Anthropic's documentation does not list it for Claude Platform on AWS. For these four platforms the SDK supplies `BetaRefusalFallbackMiddleware`, a client-side component that the developer registers on the SDK client in place of sending `fallbacks`.

One more limit concerns an API and not a cloud platform: the Batches API rejects `fallbacks`, so the parameter must be left out of batch requests.

## Choosing

The platform decides the mechanism. A live Messages call to the Claude API uses the `fallbacks` parameter with its beta value. A call through Bedrock, Vertex AI, Foundry or Claude Platform on AWS relies on the registered middleware.